Six phrasings lead to Claude Haiku 5.5 (`claude-haiku-5-5`) on the Claude API: "haiku," "haiku 5.5," "latest haiku," "newest haiku," "fast" and "cheap." It is the current Haiku and the successor to Claude Haiku 4.5. The earlier model is still served as `claude-haiku-4-5`, which is the match when a user names "haiku 4.5" specifically.